A bike shop's repair assistant walks mechanics through jobs such as bleeding hydraulic brakes. Its developer assumed that everything arriving from Claude would be words to display, and now needs to forward only the readable part to the workshop screen.

The Claude API Rust SDK puts a helper on each stream event for this: `text_delta()`. A text delta is a newly generated piece of the reply's text. The helper gives `Some(text)` for an event that carries one, so an `if let` serves as the filter:

```rust
while let Some(event) = stream.try_next().await? {
    if let Some(text) = event.text_delta() {
        print!("{text}");
    }
}
```

The body of the `if let` runs only for events with a text delta. Any other stream event is passed over and the loop moves to the next. Here `stream` comes from `client.messages().create_stream(params).accumulate().await?`.